**Design note: porting a customer-owned storage script to the Rust SDK**

Our tooling manages Amazon S3 buckets for Enterprise Frontier Safeguards (EFS) customer-owned storage, a beta feature, through Anthropic's Admin API. The existing version is in Go. This note separates what changes in Rust from what carries over.

**Change 1: the dependency.** Rust needs its Admin API methods switched on before any of these calls can be made. Add the crate with `cargo add anthropic --features admin`.

**Change 2: error handling.** Our Go code inspects the text of a failed call, since that text includes the full response body and therefore `error.details.error_code`. The Java, PHP and Ruby SDKs behave likewise. In Rust the error's text omits the body, so the port must call `error_code()` on the API error. One branch that depends on this is the check for `organization_not_eligible`, the code meaning that customer-owned storage isn't available to the organization. That case is distinct from an organization that may send the requests but lacks Anthropic's approval, where the response directs the caller to the Anthropic account team.

**Unchanged: headers the SDK supplies.** As in Go, Java, PHP and Ruby, the Rust SDK adds the credential and `anthropic-version`. For requests on External Storage, the API's record of a bucket, it also includes `anthropic-beta: efs-2026-10-01`.

**Unchanged: the header we supply.** Attach and detach are workspace requests that set `inference_data_privacy`. The SDK leaves the beta header off those, so our code keeps passing `efs-2026-10-01` explicitly on each one.